An auction house wants catalog descriptions for a backlog of lots, and finance asks what 10 million input tokens and 2 million output tokens would cost on each Claude model.

Claude's base prices are quoted per million tokens (MTok):

| Model | Input | Output |
| :-- | :-- | :-- |
| Claude Fable 5.2 | $8 | $40 |
| Claude Opus 5.6 | $4 | $20 |
| Claude Sonnet 5.6 | $2 | $10 |
| Claude Haiku 5.5 | From $0.10 | From $0.50 |

At base rates the job costs $160 on Claude Fable 5.2, $80 on Claude Opus 5.6 and $40 on Claude Sonnet 5.6. The Claude Haiku 5.5 figures are starting prices, so they give a floor of $2.

Sending the backlog through the Batch API cuts those amounts in half, since its requests are 50% off: Claude Sonnet 5.6 would come to $20.